Modified but uncommitted files are what a developer should expect after asking for a faster Claude API application. No second confirmation is needed for the editing, since requesting changes implies it. The changes arrive singly or as separate patches, which lets the developer back out one and keep the rest, and none is more than a proposal before measurement. Billed runs and commits wait for separate consent. These are the editing permissions of the claude-api skill's `/claude-api latency-optimize` workflow.